A chess-coaching site wants merges blocked whenever an agent change can't be deployed. Its developer made the preview step a required check, assuming the step would fail on a bad plan:

```bash
ant apply --dry-run .
```

That gate never trips. `ant apply` (in `ant` CLI 1.30.0 or later) syncs Claude API resources with files, and its `--dry-run` mode returns exit code 0 whether the plan is applicable or blocked. The mode exists to inform people. It prints the plan, leaves every resource untouched, and doesn't write `claude-lock.json`, the lockfile that records resource IDs.

Reviewers therefore need to read the output. A blocked plan ends with `This plan cannot be applied:` followed by the reason, for example when someone edited the coaching agent in the Claude Console.